Four errors commonly appear when content is checked against brand guidelines, according to Tribe AI. A writer can push every voice attribute to maximum intensity, mix up voice (who the brand is) with tone (how it speaks in the moment), enforce rules rigidly at the cost of natural flow, or ignore the audience. This list of common enforcement mistakes comes from "Voice Constant, Tone Flexes", a reference file belonging to the brand-voice-enforcement skill of the Brand Voice plugin for Claude Cowork.